**New to Claude Science. When Claude runs an analysis for me, where does the code actually execute, and do I get a choice?**

You can choose among three places, and each suits a different kind of work:

- **Anthropic's cloud** is the default. It needs no setup and is best for quick analyses and small datasets.
- **Your own computer** is best when you want to keep data loaded longer.
- **A server, lab machine, or cluster** is best for large or long-running jobs.

If you haven't set anything up, your Claude Science code runs in Anthropic's cloud. A quick look at a small table fits there. A job that is large or runs for a long time belongs on a server, lab machine, or cluster that you connect.